Moving an event-planning chatbot from Python to TypeScript, a developer searches for a method that skips the tool exchanges and hands back Claude's finished answer. The Python version called `until_done()`, and she assumes a similarly named method is the way in TypeScript.

In the Anthropic TypeScript SDK, the beta tool runner (the helper that executes Claude's tool calls and manages the conversation) delivers the final message when the runner itself is awaited. She creates it with `client.beta.messages.toolRunner` and writes `await runner`. The two tools below are defined earlier with the SDK's helpers:

```typescript
const client = new Anthropic();
const runner = client.beta.messages.toolRunner({
  model: "claude-opus-5-6",
  max_tokens: 1024,
  tools: [getWeatherTool, calculateSumTool],
  messages: [
    { role: "user", content: "What's the weather like in Paris? Also, what's 15 + 27?" }
  ]
});

const finalMessage = await runner;
for (const block of finalMessage.content) {
  if (block.type === "text") {
    console.log(block.text);
  }
}
```

This form suits a chatbot that shows no intermediate steps.